**I ran `/imessage:configure` just to check status, and Claude warned me about my `pairing` policy without my asking. Is it supposed to do that?**

Yes, that is intended. When the iMessage plugin's current policy is `pairing`, the `/imessage:configure` skill tells Claude to flag it immediately and not wait to be asked. The wording it gives Claude is: "Your policy is `pairing`, which auto-replies a code to every contact who texts this Mac. Switch back to `allowlist`?"

Claude is also told to offer the command that makes the switch:

```
/imessage:access policy allowlist
```

The `allowlist` policy is the Claude Code iMessage plugin's default, and it admits the sender handles you have approved, plus texts you send to yourself.